During sprint planning, Gareth hears that Model Context Protocol (MCP) gained new advice on renewing logins. He looks after an MCP server, an in-house client and the company's Authorization Server, and he worries that all three need an urgent migration.

The advice is MCP SEP-2207 (OIDC-Flavored Refresh Token Guidance, created 2026-02-04, Final), and it is fully backward-compatible. Clients that already request `offline_access`, the scope for explicitly asking for a refresh token, continue to work. Authorization Servers that already check client capabilities continue to work too. MCP Servers are not required to make any changes. The guidance is additive and does not change existing required behavior.

Gareth needs no emergency work for this SEP. Implementations that skip the guidance stay functional, though they may miss refresh tokens or issue unnecessary ones. Changes made after finalization are found in the current MCP specification and its changelog.